**Prompt caching inside a Batch API batch**

Prompt caching, which reuses tokens on later requests instead of reprocessing them, still applies to requests submitted through the Batch API on the Claude Platform. The Batch API processes a set of requests asynchronously within 24 hours and bills every token at 50% off. Since caching keeps working within a batch, the caching discount and the batch discount stack.